Before opening Claude Enterprise to every warehouse office, a distributor's security chief lists three wishes: trace a misuse case from start to finish, catch hostile behavior, and get context for enforcing company policy. Three integrations with the Claude Compliance API, which feeds Claude activity to security platforms, line up with them.

Varonis lets teams monitor Claude usage, investigate misuse across full sessions, and assess AI-related risk with data context. Tenable's integration uses visibility into user interactions to detect malicious and suspicious activity as an organization adopts Claude Enterprise. Vero Security provides security insights and context for governance and policy enforcement.

Whichever he picks, the Primary Owner first enables the Compliance API in Organization settings > API, and an access key is created under Keys. He then connects the instance to the chosen platform. Varonis and Tenable each provide a setup guide.